CEF, the Chromium Embedded Framework, is what Zoom Apps SDK camera mode uses, and it takes time to initialize. A draw call made too early fails silently, a race condition that the Zoom plugin's camera mode guide in Anthropic's knowledge-work-plugins repository marks as critical. The guide's quick start waits for CEF by placing its drawing code inside a handler for the `onRenderedAppOpened` event.

```javascript
await zoomSdk.runRenderingContext({ view: 'camera' });

// Wait for CEF to initialize
zoomSdk.addEventListener('onRenderedAppOpened', async () => {
  // draw calls go here
});
```